# Troubleshooting: Claude Code can't reach or use a directory

**A UNC share is rejected as a working directory.** Claude Code won't add most network paths, such as `\\server\share`, to the folders Claude works in, because looking up such a path can contact the host it names. The fix on Windows is to map the share to a drive letter and pass that drive with `--add-dir` when you launch Claude Code.

**Reads fail with `Operation not permitted` in a background session on macOS.** Check whether the file sits in a protected folder such as `~/Desktop`, `~/Documents`, or `~/Downloads`. For background sessions on macOS, the session host requests access to those folders separately from your terminal when Claude needs to read or write there. Grant folder access to background sessions to resolve the error.

**A file tool refuses a path, even in `bypassPermissions` mode.** Look for `permissions.blockReadsOutsideWorkingDirectories` or `permissions.blockWritesOutsideWorkingDirectories` set to `true`. These keys make Claude's file tools refuse paths outside the working directories in every permission mode, so switching modes doesn't help. You can leave the key on and still keep that one folder reachable by adding it as a working directory, for example with `/add-dir`.

**After `/cd`, the new project's hooks, skills, or MCP servers are missing.** The `/cd` command moves a session to another primary working directory. Before Claude Code v2.1.246, it didn't apply the destination's settings, hooks, MCP servers, or skills until you resumed the session. In those earlier versions the trust prompt also didn't list what the directory's settings would activate. Check your version; if it is older than v2.1.246, resume the session to pick up the destination's configuration.